**Does Charm Industrial use Claude for lab science too? I had the impression its chemists work with it on experiments.**

That impression is correct. The chemistry lab at Charm Industrial, a company that removes carbon by converting plant residues into bio-oil for underground storage, uses Claude for two things: designing experiments and analyzing results faster. Anthropic's case study on Charm Industrial lists this under accelerated research and development. The need comes from volume, since the lab generates thousands of experimental data points that require rapid analysis.